The per-session plugin limit in Claude Tag is 200. It counts the plugins that one session loads across all of its Bundles combined, and once the count reaches 200 the session loads no more. This limit is separate from the one in the Claude Tag API (beta, Claude Enterprise organizations only) that caps a request adding a plugin to one Bundle at 200 distinct IDs and returns `plugin_limit_exceeded`.